**Getting the largest context window when chatting with Claude**

One million tokens is the biggest context window, meaning capacity for ingested content, offered in Claude chat to Pro, Max, Ultra, Team and Enterprise subscribers. Seven models reach it. Two come from the Fable family (Claude Fable 5.1 and Claude Fable 5.2), two from Opus (Claude Opus 5 and Claude Opus 5.5), two from Sonnet (Claude Sonnet 5 and Claude Sonnet 5.5), and one from Haiku (Claude Haiku 5.5). A user who wants the most room in a chat picks one of these seven.